When traffic spikes, an auction site's lot-description writer scales out, and the new pods are refused by the Claude API because each identity ends with its own pod name. Adding names one at a time can't keep up.

The identity is a SPIFFE ID from Idira Secure Workload Access (SWA), matched by the `subject_prefix` of a Workload Identity Federation rule. When the ID ends with a pod or container name, replace that part of `subject_prefix` with `*`:

```text
spiffe://prod.example.com/k8s-nodegroup/ns/my-namespace/sa/my-service-account/*
```

A `subject_prefix` ending in `*` gives access to every workload whose SPIFFE ID starts with the prefix, so the character before the `*` matters. Keep the `/`. Without it, the rule also matches `my-service-account-2`, a different service account. Use `*` only when part of the ID changes; otherwise match the full SPIFFE ID.